**We store OAuth tokens in a Managed Agents vault. Are those under our customer-managed key, and can they be read back through the API?**

The answer to both is no. Vault credential values in Claude Managed Agents (beta), such as OAuth tokens and client secrets, are encrypted with Anthropic's key, even when you use customer-managed encryption keys (CMEK) on Claude Platform. This differs from other Managed Agents data such as agent configurations, environments and sessions, which your key does encrypt.

As for reading them back, credential values are write-only. You can supply them, but they are never returned in API responses.